**Shared thread links in Claude: what viewers can do**

A shared thread link in Claude points to a thread from a personal project, and it comes with three limits for whoever opens it. The viewer must be signed in. Access is read-only, so the viewer can only read the thread. Attachments are not visible to the viewer. The Claude changelog set out these conditions on November 13, 2026, when it announced link sharing for project threads as a beta on Pro and Max plans.